**When should I click Resume: right after editing the agent?**

*First time pausing anything in self-hosted Claude Managed Agents. Risk detection flagged an agent and I want the sequence right.*

Wait until the existing sessions are updated too. The order is:

1. Go to the page showing the agent's findings, click **Pause agent**, and confirm.
2. Apply the fix, then update the agent's existing sessions, which otherwise keep their original tools.
3. Click **Resume**, then confirm by clicking **Resume agent**.

Know the cost before step 1. Pausing stops running sessions, blocks new ones, and ends the sandboxes of all the agent's sessions. Resuming won't restore those sandboxes.